Some reports in a city-planning tool's archive read as unfinished, although the bulk job marked them successful. The tool files every successful item as complete, and nobody reviews the output until the following week.

The tool sends its requests to Claude through the Message Batches API, which processes Messages requests asynchronously, and it uses Resumable Messages. Under that combination, a result of type `succeeded` can be a paused turn that still has to be continued. The type alone doesn't prove that the turn finished.

Two changes fix the pipeline. First, check each `succeeded` result for a pause before filing it. Second, resume paused turns promptly: a paused turn has a resumption token, and that token can expire soon after the batch ends. The check belongs right after `processing_status` becomes `ended`, since a weekly review may come too late.